**Briefing: The Fifth MCP Spec Release and Where Servers Can Run**

On July 28, 2026, Anthropic's Claude changelog announced that the fifth spec release of the Model Context Protocol (MCP) was live. The entry ran under the headline "MCP's fifth spec release lets servers run on serverless and edge infrastructure" and was filed under the Plugins feature and the Engineering department.

**What the release contains.** The changelog summarized the release as three changes: a stateless core, a versioned extensions framework, and hardened authorization.

**The change behind the headline.** Of the three, the stateless core is the one that concerns deployment. Before this release, MCP was a bidirectional stateful protocol. The fifth release moved it to a request/response model, and "stateless core" is the changelog's name for that move. Anthropic gave the consequence directly: MCP servers can deploy on serverless and edge infrastructure.

**Status in Claude products.** The announcement made separate statements about the specification and about Claude. The spec release itself was described as "now live" on July 28, 2026. Claude's support for it was described as in progress, in the sentence "Support is rolling out across Claude products." The entry did not list individual products or give a completion date for that rollout, so it should be read as reporting a finished spec release together with product support that was still arriving on that date.